# Decision guide: Claude desktop app or Claude Code CLI on Linux

Linux support for the Claude desktop app is in beta. The app offers Chat, Cowork (its mode for longer agentic work) and Claude Code, but a few things are still missing. These questions help you choose between the app and the Claude Code command-line interface (CLI).

**Which distribution do you run?**
The beta supports Debian-based distributions only: Ubuntu 22.04 or later, or Debian 12 or later, on x86_64 or arm64. Other Debian-based distributions that meet those requirements may work but aren't officially tested. Fedora and RHEL aren't supported yet. On a distribution that isn't Debian-based, such as Fedora or Arch, run the CLI.

**Do you need Claude to control apps and the screen?**
That feature is called Computer Use, and the Linux beta of the desktop app doesn't include it.

**Do you depend on the Quick Entry global hotkey?**
The answer turns on your display system. Under X11 the hotkey works. Under native Wayland it works only through the GlobalShortcuts portal of your desktop environment, so check that your environment provides that portal.

**What is the fallback?**
For anything the Linux desktop app doesn't offer yet, turn to the Claude Code CLI. It runs the same Claude Code engine as the app and supports a wider range of Linux distributions.

| Situation | Result |
|---|---|
| Ubuntu 22.04 or later, Debian 12 or later | The desktop app is supported |
| Fedora or RHEL | The desktop app isn't supported; use the CLI |
| Quick Entry on X11 | Works |
| Quick Entry on native Wayland | Requires the GlobalShortcuts portal |
| Computer Use | Not available in the Linux desktop beta |